**My integration test sends a Cowork message in Claude Desktop, queries the Compliance API right away, and fails. Is capture broken?**

An immediate miss does not prove that. New local sessions (sessions on users' machines) and new messages show up in Compliance API results after a short processing delay, typically within minutes. A session that is absent just after it starts is not necessarily uncaptured, so let the test wait and query again before failing.

If the session stays absent, review the capture conditions. The session endpoints serve only Claude Enterprise organizations, the Compliance API must be enabled for the organization, and the user must be signed in with their Claude Enterprise account. Local sessions under zero data retention (ZDR) are excluded from list results.